# Decision Guide: Which Ratios Belong in a Comps Sheet?

A comps sheet compares peer companies on a chosen set of metrics. The comps-analysis skill in Anthropic's financial-services GitHub repository tells Claude to choose those metrics for the question at hand, noting that a valuation analysis is not an efficiency analysis. It also limits the count, holding that 5-10 meaningful metrics are worth more than 20 that do not matter. The cases below pair the skill's guidance with its ratio definitions.

**If cash generation is the key story,** add free cash flow (FCF) metrics. Two are defined, and they use different bases. FCF Margin is free cash flow divided by revenue. FCF Conversion is free cash flow divided by operating cash flow.

**If the peers are financial services companies,** ROE (return on equity) is among the optional additions the skill lists. It equals net income divided by shareholders' equity. The companion measure, ROA (return on assets), keeps net income on top and uses total assets underneath.

**If the peers are manufacturers,** Asset Turnover is one of the listed options. The formula is revenue over total assets.

**If debt is to be compared across the group,** the skill's Debt/Equity ratio takes total debt and divides it by shareholders' equity.

**If an industry-specific metric is not critical to the analysis,** leave it out. The skill says most comps work fine with core metrics alone.

**Whatever is selected,** two more principles apply. Formulas should be simple enough for everyone to understand, since the skill values transparency over complexity. The notes section should record which metrics were chosen and the reasons, and the pre-delivery checklist confirms that it covers sources and methodology as well.